Claude Code can find a plugin marketplace from either its root directory or its JSON file. Pointing at the root, the folder holding `.claude-plugin/marketplace.json`, is done with the `path` field of a `directory` marketplace source. Pointing at the file makes Claude Code read it where it sits and go two levels up to find the root, which is why it belongs at `<root>/.claude-plugin/marketplace.json`. That second behavior is the `path` field of a `file` marketplace source.

```json
{ "source": "file", "path": "/opt/your-marketplace/.claude-plugin/marketplace.json" }
```